**Totals aren't enough for me. Can I see Claude Code's auto mode classifier calls one at a time?**

Yes, through OpenTelemetry events, provided you run Claude Code v2.1.349 or later. Take the `api_request` events and filter the `query_source` attribute for `"auto_mode"`. That shows individual classifier requests, the checks Claude Code sends itself before running actions such as shell commands. The result can include other auto mode checks as well, so don't assume every matching event is a classifier request. Classifier requests appear in OpenTelemetry data when you use credentials such as an API key, cloud account, or Enterprise `/login` sign-in. The session transcript doesn't list them.